A university's research computing group is retiring its old git server, and Tomás must relocate the plugin catalog without asking hundreds of staff to reinstall anything. Claude Desktop on 3P has a procedure for this, provided the new source contains the same plugin marketplace (the `marketplace.json` catalog that lists plugins).

1. Update every device to Claude Desktop 3.6556.1 or later.
2. In the new source's `marketplace.json`, keep the marketplace `name` and the plugin names the same as before:

```json
{
  "name": "acme-internal",
  "owner": { "name": "Acme IT" },
  "plugins": [
    {
      "name": "expense-policy",
      "source": "./plugins/expense-policy",
      "description": "Answers questions about Acme travel and expense policy"
    }
  ]
}
```

3. In one configuration change, delete the old `allowedPluginMarketplaces` entry and add the new one with `expectedName` set to that `name`, in the same letter case: `acme-internal` here.
4. Leave `expectedName` set, because without it a device that hasn't loaded the new source yet uninstalls the plugins.